**Hook that runs before a skill's shell commands: what's in the input?**

That's Claude Code's `PreSkillShellCommand` event (v2.1.332 or later), which fires before an injected command, a shell command that runs while a skill or command loads. Your handler gets the common hook input fields, including `permission_mode`, plus these:

| Field | Meaning |
| :- | :- |
| `tool_name` | The tool that runs the command, `Bash` or `PowerShell` |
| `tool_input.command` | The shell command as it would run |
| `tool_use_id` | ID of this command |
| `command_name` | The skill or command that is loading |
| `command_source` | Where that skill or command comes from |
| `invoked_by` | Who triggered it |

Don't try to look up `tool_use_id` in the transcript, because it names no tool call there.